**NetworkPolicy enforcement and the egress lockdown**

The egress lockdown in the Claude Agent SDK Kubernetes hosting cookbook is the restriction meant to keep agent pods from reaching hosts other than the Anthropic API. It only works if the cluster's CNI, its network plugin, enforces `NetworkPolicy`. The cookbook names Cilium, Calico, GKE Dataplane V2, and EKS with the VPC CNI policy add-on as setups that do. On a CNI that ignores `NetworkPolicy`, agent pods can reach the internet.